A team runs a travel-planning agent in Managed Agents. Comparing hotel prices means dozens of calls to their search tool, and they would like Claude to write one script that runs every search and returns the three cheapest rooms.

The feature they are describing is programmatic tool calling, in which Claude calls your tools from code running in a code execution container. It is not available in Managed Agents, so no setting on their agent will turn it on.

To use it, the team builds the price-comparison step on the Messages API, where programmatic tool calling is available. That request needs a supported model, such as Claude Sonnet 5.5, and the code execution tool at version `code_execution_20260120` or later. The model is then not re-sampled between the hotel searches made inside one code execution.